**`unauthorized_client` in Claude sign-in: one cause or several?**

Three cases, and the endpoint narrows them down. For signing in with Claude (beta):

1. **Code exchange, Offline access off.** The person approved a request with `offline_access`, and **Offline access** was then turned off on the app's **Permissions** tab. Turn it back on. The refusal doesn't spend the authorization code, so send the same code again before it expires.
2. **Code exchange, any other cause.** Contact your Anthropic account team.
3. **Revocation endpoint.** A public client (one that sends no client assertion) sent `connection_id` or `user_profile_id`. Send `token` instead.

At a code exchange, check the **Offline access** setting first, since it separates the first case from the second.